# Questions about importing a Claude Desktop zip file in Claude for Government

**Can I import a file that was exported in another agency's deployment?**
No. A tenant is your agency's Claude for Government deployment, and every Claude Desktop export zip file carries its tenant's ID as a label. The import checks the label against the tenant you're signed in to. If they don't match, you see **That export was made in another organization**, and you need a zip file that was exported in your tenant.

**Claude Desktop asks whether the file is my own export. Which button do I click?**
For a file that you made, click **Import as my own**. Use **Import sessions only** when someone else made the file.

**Do I have to set up my memory again?**
No. The zip file includes your memory and some app preferences, and neither requires a step on the new computer.

**I already created a project on the new computer with the same name as one in the file. What happens?**
Once the import finishes, the **Duplicates** step lists that project. **Keep separate** leaves the imported project whole.

**What if I merge in the Duplicates step instead?**
There, **Merge into existing** moves the chats and memory of the imported project into the project you created. The imported files end up in a folder outside your project. If your project has its own instructions, the imported instructions are dropped.

**Which computers can exchange these files?**
Both must run Claude Desktop 6.6395.0 or later on the same operating system (macOS, Windows, or Linux), and your organization must allow the move. When it does, **Settings > Import & export** shows an **Export…** button.